One email to a payroll software company says that Friday's pay run failed, the admin password needs a reset and the dashboard font is hard to read. The router, which calls `claude-haiku-5-5` through the Claude API and returns a single intent (request category), chose the password.

When a customer presents multiple issues in a single interaction, Claude might have difficulty identifying the primary concern. The fix is to clarify the prioritization of intents in the prompt, so that Claude can better rank the intents it extracts and pick out the primary one. The company decides the order, for example:

```text
If a ticket raises several issues, rank them in this order and return the highest:
1. Failed pay run
2. Account access
3. Product feedback
```

Under this ranking, the email's primary concern is the failed pay run.